**Q: The people reading my slash command docs are developers, so I should write for experts. Isn't that the recommended style?**

No, the command-development skill in Anthropic's plugin-dev plugin recommends the reverse. Under "Accessible", it says: "Assume reader is beginner". That is one of five style points for documenting Claude Code slash commands. The writing should be clear and concise, with no unnecessary words. It should use active voice, so "Run the command" is preferred to "The command can be run". Terminology should be consistent, with the same terms used throughout. Finally, the text should be formatted well, using headings, lists and code blocks.